Claude Enterprise gained a set of security and admin features in an Anthropic announcement dated November 5, 2026. The set had four parts: a security center, inference hooks (generally available), centralized management, and additional access controls. The access controls cover signing members out through the Admin API, a self-serve IP allowlist, and blocking personal and other outside Claude accounts in Claude Desktop on managed computers. Anthropic made the features available for Claude Enterprise, with some exceptions during beta that are listed in the Help Center.